Sofia defines custom tools for a warehouse inventory agent. Most of her code only declares tools, but one module reaches into the underlying server object and relies on its type. She is planning for the coming move to a new MCP library version and wants to know which files need work.

In the Claude Agent SDK for TypeScript, that object is `createSdkMcpServer().instance`. Release 0.3.340 deprecated the MCP SDK v1 server found there. The release that adopts the v2 peer dependency, `@modelcontextprotocol/server` `^2.3.0`, makes it a v2 server with a new type.

Her tool declarations are safe, because these keep their arguments:

```ts
createSdkMcpServer({ name, tools })
```

The `tool()` function keeps its arguments too. Only the module that touches `.instance` needs Sofia's attention.